`deletion_protection` defaults to on for every `anthropic_beta_claude_tag_slack_channel`, whether you declared the channel from scratch or imported it into Terraform. As long as the value is `true`, the plan fails for each action that would destroy the resource: running `terraform destroy`, deleting the resource block, and changing the `slack` argument. Destroying the resource would remove the channel from Claude Tag along with its sessions and memory. The Claude Tag API is in beta, for Claude Enterprise organizations only.